No owner for the router prompt is recorded anywhere in the support-desk example of Anthropic's single-agent-loop-kit, and two of that prompt's lines conflict on "when will it arrive" when a customer gives only an order number. A single prompt line is the only guard against ineligible returns, so the returns team is asked if `create_return` should refuse them itself. The account team is asked about masked addresses from `get_account` and `update_shipping_address`. It was also unconfirmed that two days of traces represent typical traffic. The as-tool run's plan of 2026-10-09 gathers these under "Open questions for owners".